**Q: Can I test inviting someone to our Claude org from Python with a random Gmail address? It's only a dry run, right?**

It isn't a dry run. Creating an invite through the Admin API sends the recipient a real email with a sign-up link and records the role they get on accepting. With the Anthropic Python SDK (`anthropic>=1.1.0`) and a client holding admin credentials:

```python
invite = client.beta.organization.invites.create(email=INVITE_EMAIL, role="user")
print(invite.id, invite.email, invite.role, invite.status)
print(f"expires {invite.expires_at:%Y-%m-%d}")
```

`INVITE_EMAIL` holds the recipient's address. The returned invite carries `id`, `email`, `role`, `status` (such as `pending`) and `expires_at`.

An outside address may also fail. Some organizations accept invites only to their own email domain, and in those an invite to any other domain returns a 400.